**Do we need a big-bang switch with downtime to go from our existing Anthropic organization to Claude Models on Google Cloud (Anthropic managed)? I'd much rather shift one service at a time.**

One service at a time works. Your existing Anthropic organization and the new one for Claude Models on Google Cloud (Anthropic managed) are independent, and both can serve traffic in parallel. You choose the schedule and can move workloads gradually. The existing organization keeps its current billing, while usage on the new one bills through Google Cloud Marketplace.

Before production traffic shifts, check the rate limits for Claude Models on Google Cloud (Anthropic managed). The new organization's limits appear on the **Rate limits** page in the Claude Console.